**`sources.instructions`, `sources.model` and `sources.reply_mode`**

`sources.instructions`, `sources.model` and `sources.reply_mode` are nested schemas of `anthropic_beta_claude_tag_slack_workspace`, the resource for a connected Slack workspace in the Anthropic Terraform provider (public beta). The three have an identical layout. Each contains these six nested attributes, all of them read-only:

```text
default
slack_channel
slack_default
slack_grid_channel
slack_parent_channel
slack_workspace
```

For example, `slack_parent_channel` exists as `sources.instructions.slack_parent_channel`, as `sources.model.slack_parent_channel` and as `sources.reply_mode.slack_parent_channel`.